**Capacity memo: token planning for a screenshot-heavy workload on Claude Opus 4.7**

Our dashboard-review agent sends screenshots to Claude Opus 4.6. This memo covers what changes in token use if it moves to Claude Opus 4.7.

**Price.** Opus 4.7 launched on April 16, 2026 at $5 / $25 USD per MTok (million tokens), identical to Opus 4.6. Anthropic called it its most capable model at launch for complex reasoning and agentic coding. It includes an updated tokenizer and API breaking changes versus Opus 4.6, so we will review the migration guides first and measure token counts again.

**Images.** High-resolution image input came with the launch. The maximum resolution rose from 1,568 to 2,576 pixels on the long edge, which was meant to improve screenshot understanding, computer use and document analysis. The support is automatic and takes no beta header. An image on Opus 4.7 might use up to approximately 3x more image tokens than on prior models, so an unchanged per-token price does not guarantee an unchanged bill.

**Pacing.** Task budgets entered beta on Opus 4.7 on April 16, 2026, with the `task-budgets-2026-03-13` beta header required. We would give Claude a token budget spanning the full agentic loop, meaning thinking, tool calls, tool results and output. Opus 4.7 watches a running countdown, prioritizes accordingly and wraps up gracefully as tokens are consumed. The budget is advisory, so this memo does not count it as an enforced ceiling.

**Headroom.** The Rate Limits API, released on April 24, 2026, allows an administrator to read programmatically the limits configured for the organization and its workspaces. An administrator will query the agent's workspace and compare its limits with the new measurements.